The troubleshooting topic "The JSON is cut off" addresses structured outputs in the Claude API that end early, and three of its notes describe only models later than Claude 5.5. They cover leaving room for twice the output, output that the response doesn't return, and stopping before the limit. Claude Mythos Preview and models numbered 5.5 or lower, such as Claude Fable 5.2, fall outside all three.